Three intents, such as order tracking, refunds and general feedback, make a modest classification problem, and Claude Haiku 5.5 suits ticket routing of that kind. The problem changes if the intent list grows very long, if labeling depends on deep expertise in the subject, or if complex reasoning is needed to place a ticket. A developer weighing cost against accuracy and response time on the Claude API may then opt for the larger Sonnet model.